**JSON body or form fields for the Entra call from a pod?**

*Need the first hop toward the Claude API on AKS, and where the token sits in the reply.*

Send a form POST to your tenant's token endpoint. The grant is `client_credentials`, and the contents of the Kubernetes-projected token file serve as the `client_assertion`. In Python:

```python
import os
from pathlib import Path

import requests

response = requests.post(
    f"https://login.microsoftonline.com/{os.environ['AZURE_TENANT_ID']}/oauth2/v2.0/token",
    data={
        "client_id": os.environ["AZURE_CLIENT_ID"],
        "grant_type": "client_credentials",
        "scope": "api://<APP_ID>/.default",
        "client_assertion_type": "urn:ietf:params:oauth:client-assertion-type:jwt-bearer",
        "client_assertion": Path(os.environ["AZURE_FEDERATED_TOKEN_FILE"]).read_text(),
    },
    timeout=5,
)
response.raise_for_status()
entra_token = response.json()["access_token"]
```

`<APP_ID>` is the client ID of the app registration that represents the Claude API audience, while `AZURE_CLIENT_ID` is the managed identity's. The Entra token arrives in the response's `access_token` field.